**Knowing when a skill has been tested enough**

Round after round, the person reviewing an Agent Skill's outputs leaves every comment blank because nothing looks wrong. That is one sign the work is done. Another is that a new iteration brings no meaningful gain over the previous one, and a third is simply that the results satisfy you. Reaching any of these points means you can end the cycle of revising, rerunning, grading and reviewing known as the eval iteration loop.